Sometimes a person who signed in to Claude Code with a Claude account opens Settings > Account and finds no Claude Code sign-ins among the sessions. Logging out of Claude Code alone is still possible by removing its authorization token on a different page. Click the trash can icon to delete the token; that control is in Settings > Claude Code.